# Review comments on a team's upgrade to Claude Code 2.1.299

A reviewer checks a team's Claude Code configuration and notes against version 2.1.299, released October 14, 2026.

**Comment 1: the MCP allow rule.** The team has an MCP server whose normalized name is `a__b`, and this allow rule:

```
mcp__a
```

The release limited allow rules to the server they name, so this rule stopped covering `a__b`, and likewise `a_`. The form is `mcp__<server>__*` with the whole normalized name:

```
mcp__a__b__*
```

Agent `tools:` lists need the same entry, since they were changed to take only the named server's tools, with a `__`-containing server written as `mcp__<whole name>__*`.

**Comment 2: styling in the team's mod.** The mod, an extension built on Claude Code's hooks, sets `bold` on `Text`. That was deprecated in favor of `weight`, which arrived with `size`, `mono` and `tabular`. Named spacing steps, `xs` to `xl`, were added to `Box`.

**Comment 3: planned use of `$.session.identity()` and `$.prompt.media`.** Both were added for mods installed by managed settings, so confirm how this mod is installed. The first reports how the session is signed in, and adds organization and email when managed `forceLoginOrgUUID` lists that organization. The second lets a `prompt.submit` hook read the bytes of an attached image or document.

**Comment 4: non-interactive runs.** Handle a timeout error from `/btw` side questions. It began appearing once a question had gone 11 minutes unanswered.

**Comment 5: onboarding notes.** Mention that agent view gained `/effort` and `/fast` for choosing what new sessions start with, and that a bare `/model`, `/effort` or `/fast` there opened a picker. Add that `/usage` started warning about max effort, workflows, always-on context and large tool results.